Dovetail is a plugin listed on the Claude marketplace. It connects a user's customer intelligence to Claude. The marketplace listing for Dovetail sums up the plugin with the line "Turn scattered feedback into decisions grounded in customer evidence," and it adds that the connection will "put real customer data behind every answer." Both statements are the listing's own description of what the Dovetail plugin does.